**One status enum for all the Task tools?**

*Writing types for the Python Agent SDK task tools. Same status values everywhere?*

Not quite: the write side has one more value than the read side. The optional `status` input of `TaskUpdate`, the tool that patches a task, accepts `"pending"`, `"in_progress"`, `"completed"`, or `"deleted"`. The `status` that comes back from `TaskGet` (one task) and `TaskList` (the task list) is limited to the first three, so `"deleted"` never appears there. Two types capture the difference:

```python
from typing import Literal

UpdateStatus = Literal["pending", "in_progress", "completed", "deleted"]
ReadStatus = Literal["pending", "in_progress", "completed"]
```